**Imports for Claude streaming in Java? My editor has no auto-import and I'm tired of guessing.**

The four streaming classes of the Anthropic Java SDK are spread over three packages:

```java
import com.anthropic.core.http.StreamResponse;
import com.anthropic.helpers.MessageAccumulator;
import com.anthropic.models.messages.Message;
import com.anthropic.models.messages.RawMessageStreamEvent;
```

`StreamResponse`, the type that `client.messages().createStreaming(params)` returns, belongs to `com.anthropic.core.http`. `MessageAccumulator`, the helper that builds the final message out of the events, belongs to `com.anthropic.helpers`. The remaining two share `com.anthropic.models.messages`: `RawMessageStreamEvent` is the type of each event in the stream, and `Message` is the finished result you get from the accumulator.